**Incidental personal data in Anthropic's training data**

Incidental personal data is information about people that ends up in training material without being sought. Anthropic does not actively set out to use personal data to train Claude models. Its training data may still include some, because a large amount of data on the Internet relates to people and publicly available Internet information is one of Anthropic's training sources. Anthropic explains this to customers of its commercial products, such as Claude for Work and the Anthropic API.